A DevOps engineer wrote a small script that supplies credentials to Claude Desktop. The script is sometimes slow, so he wants to set its timeout, and he wants the app to run it again silently when a refresh is needed. Such a script is a credential helper, and two managed keys control these behaviors.

Claude Desktop v1.8089.0 (2026-05-19) added the integer `inferenceCredentialHelperTimeoutSec`, the credential helper timeout. Then v1.10628.0 (2026-06-02) added the boolean `inferenceCredentialHelperSilentRefreshEnabled`, which re-runs the helper for silent refresh. These are the MDM names for plist or registry deployment. In JSON, for a local file or bootstrap remote configuration, they are `timeoutSec` and `silentRefreshEnabled` under `inference.credential`:

```json
{
  "inference": {
    "credential": {
      "timeoutSec": "<integer>",
      "silentRefreshEnabled": true
    }
  }
}
```

To use both keys together, his machines need v1.10628.0 or later.